The address where the API posts traces for an Anthropic telemetry destination comes from one of two places. By fallback, it is the destination's base `endpoint_url` plus the path `/v1/traces`. A destination can instead have a full URL registered for traces, and the API then posts to that URL. The Anthropic Terraform provider's `anthropic_beta_telemetry_destinations` data source shows the full URL exactly as registered, or `null` when none exists and the fallback applies, in `items.traces.endpoint_url`.